A product manager is drawing up the launch schedule for her company's Claude plugin and asks how many rounds of checking stand between the code and a public listing. She wants to leave room for fixes at each one.

A plugin is checked at three points before it's listed in Anthropic's directory. The first is the Claude Code command `claude plugin validate`, which runs on the developer's machine and looks for syntax and schema errors. The second is the **Validate** button in the developer portal at claude.ai/directory/manage. It runs every validation check, including the directory's own README, license, and name checks, which the command leaves out. The third is the scan after submission, which checks the plugin's files again and runs a security scan.

The portal checks more than the command does, so her schedule shouldn't treat a local pass as final.